A security analyst at a retailer receives a ticket that names one rule, by ID, in the federated identity setup of the company's Claude API organization. The ticket asks him to inspect that rule alone and correct it if it is wrong.

Two of the Claude API's Federation endpoints, which manage workload identity federation (WIF), address a single federation rule. They share a path that ends in the rule's ID:

```
GET  /v1/organizations/federation_rules/{federation_rule_id}
POST /v1/organizations/federation_rules/{federation_rule_id}
```

He retrieves the rule with `GET` (Get Federation Rule) and changes it with `POST` (Update Federation Rule), substituting the ticket's ID for `{federation_rule_id}`. Before either request he needs an OAuth access token with the `org:admin` scope. Running `ant auth login --scope org:admin` supplies one, and so can a workload identity federation rule. The endpoints do not accept Admin API keys.